**Q: My reading is that Adobe CX Enterprise Coworker doesn't forbid personal data in prompts outright but puts conditions on it. Have I got that right?**

You have. The plugin's Claude marketplace listing includes a Personal Data note: "If you include personal data in your prompts, only add what's necessary and only if you have the right to use it." Two conditions follow from that wording, and both apply together. One limits the amount, so a prompt should carry only the personal data that is necessary. The other concerns permission, so you should include the data only when you have the right to use it. The note is addressed to the person who writes prompts for Adobe CX Enterprise Coworker.